Simple Chat App, the Claude Agent SDK demo in the GitHub repository anthropics/claude-agent-sdk-demos, is run with three commands:

```bash
cd simple-chatapp
npm install
npm run dev
```

The last command starts two servers together: the backend server on http://localhost:3001 and the Vite dev server on http://localhost:5173. The address to open in a browser is http://localhost:5173. The README's prerequisites are Node.js 18+ and Claude Agent SDK credentials, set through the `ANTHROPIC_API_KEY` environment variable.